`400 cmek_key_disabled` on a Plugins API delete means that the plugin still exists. This response can occur for a plugin in the library marketplace while the Claude Enterprise organization's customer-managed encryption key is unavailable. The library marketplace is the marketplace that the first upload creates. Before such a plugin is deleted, its skills must be withdrawn from claude.ai, and the withdrawal needs the key. Restoring the key clears the block.